**`client.beta.agents.create` with restricted web tools (Python)**

`client.beta.agents.create` in the Python SDK creates a Claude Managed Agents agent (beta header `managed-agents-2026-04-01`), and its `tools` argument can restrict the web tools. This agent searches only two sites and never fetches from one host. `user_location` localizes `web_search` results, and `max_content_tokens` caps the content that `web_fetch` puts into context.

```python
client = Anthropic()

agent = client.beta.agents.create(
    name="Research Agent",
    model="claude-opus-5-6",
    tools=[
        {
            "type": "agent_toolset_20260401",
            "configs": [
                {
                    "name": "web_search",
                    "allowed_domains": ["docs.example.com", "arxiv.org"],
                    "user_location": {
                        "type": "approximate",
                        "country": "US",
                        "timezone": "America/Los_Angeles",
                    },
                },
                {
                    "name": "web_fetch",
                    "blocked_domains": ["ads.example.com"],
                    "max_content_tokens": 50_000,
                },
            ],
        }
    ],
)
```